A support-tooling engineer has an agent that talks to three outside services. To see which ones came up, she has been sending test prompts and guessing from the answers.

The Claude Agent SDK reports this directly. At the start of each query, Claude Code emits a `system` message with subtype `init`, and it includes the connection status of every Model Context Protocol (MCP) server, the components that supply external tools. The `status` field can be `"pending"`, `"connected"`, `"failed"`, `"needs-auth"` or `"disabled"`.

In TypeScript, she logs the list inside her message loop:

```typescript
if (message.type === "system" && message.subtype === "init") {
  console.log("MCP servers:", message.mcp_servers);
}
```

The Python SDK exposes the same list as `message.data.get("mcp_servers")` on a `SystemMessage` whose `subtype` is `"init"`. A `"pending"` value is not a failure on its own.